**I'm curious about the person behind Syracuse University's Claude adoption. Is Jeff Rubin an outside IT hire, or did he come from inside the school?**

He came from inside. Jeff Rubin had been teaching at Syracuse University for 30 years when Anthropic interviewed him for its customer Q&A. He said that about five years before that interview he started working with the chancellor on a digital transformation strategy, and that two years before it he was appointed the university's inaugural Chief Digital Officer, meaning the first person to hold the post. In that job he oversees enterprise security, applications, academic computing, research computing, and what he called the newest area, data and AI. He also holds the title Senior Vice President.